# Worked example: one laptop's first sign-in to a Claude apps gateway

Priya's company runs a Claude apps gateway and declares its network block in the `gatewayInternalNetworks` managed setting. Her first attempt to sign in to Claude Code meets three obstacles.

She runs `/login` and gets the standard account picker rather than the **Cloud gateway** screen. Her laptop's managed settings don't set `forceLoginMethod` or `forceLoginGatewayUrl`, so IT deploys the managed settings file to it.

At the next start, Claude Code prints `Gateway login is configured in managed settings, but this Claude Code build does not include Cloud gateway support.` Her installed build is older than gateway support, and she updates to a release that includes it.

Working inside WSL2, she tries again and reads `Claude Code only signs in to <host> from inside its declared network <block> (managed settings), and this machine is connecting from <ip>, outside it`. The WSL2 NAT segment lies outside the declared block, just as a VPN address pool, a container NAT segment or someone else's network can. She runs `/login` from the host OS on the company network and signs in. Had the address shown been the company's own public space too, the administrator could have replaced the gateway's entry with a block covering both, up to `/8`.

Her friend Tom works at a company whose gateway has a private address. His `/login` stops at `Gateway login would go through proxy <proxy>, which is not on a private network`, because his `HTTPS_PROXY` hostname resolves to a public address. He adds the exact `NO_PROXY` entry that the message names, making the connection direct. A proxy that resolved only to private addresses would have been accepted.